**Reusable behavior across projects, with the option to drop coding instructions**

If you want a customization for the Claude Agent SDK that persists as a file, carries over from one project to another, and can leave out coding instructions while keeping the `claude_code` preset's tool guidance and built-in safety, CLAUDE.md and `append` fall short, since both allow additions only. The fitting method is an output style. You manage it through the CLI and its files, give it user or project scope, and can put it under version control.